**Who's driving versioning and capability negotiation for MCP Apps, and is it finished?**

It is listed as ongoing. The MCP Apps Working Group charter (initial version 2026-05-21) has a workstream called specification and SDK evolution, with the status In Progress. It covers four things: protocol alignment, capability negotiation, versioning, and maintenance of the `@modelcontextprotocol/ext-apps` SDK.

Three champions are named by GitHub handle: @idosal (Ido Salomon), @liady (Liad Yosef) and @ochafik (Olivier Chafik). These are also the three leads of the group. The charter gives no target date for this workstream. MCP Apps is the official extension for interactive user interfaces over the Model Context Protocol.